**I assumed the participants listener in the Zoom plugin's Meeting SDK Linux reference runs my co-host callback on every co-host change, whether the role is granted or removed. True?**

Not true: it runs only when `isCoHost` is true. In the partner-built Zoom plugin (anthropics/knowledge-work-plugins), `MeetingParticipantsCtrlEventListener` implements `IMeetingParticipantsCtrlEvent` from `meeting_service_components/meeting_participants_ctrl_interface.h`. Its `onCoHostChangeNotification(unsigned int userId, bool isCoHost)` checks that flag before calling the co-host callback, `onIsCoHost`. The host callback, `onIsHost`, is called from `onHostChangeNotification(unsigned int userId)` whenever it is set. The listener leaves `onUserJoin`, `onUserLeft` and `onLowOrRaiseHandStatusChanged` empty.

```cpp
void onUserJoin(IList<unsigned int>* lstUserID, const zchar_t* strUserList) override {}
void onUserLeft(IList<unsigned int>* lstUserID, const zchar_t* strUserList) override {}
void onHostChangeNotification(unsigned int userId) override {
    if (onIsHost) onIsHost();
}
void onCoHostChangeNotification(unsigned int userId, bool isCoHost) override {
    if (isCoHost && onIsCoHost) onIsCoHost();
}
void onLowOrRaiseHandStatusChanged(bool bLow, unsigned int userid) override {}
```